# Platform Help Desk: Four Requests About SPIFFE and the Claude API

An internal platform team received these tickets about Anthropic's Workload Identity Federation (WIF), which lets workloads authenticate to the Claude API with JWT-SVIDs, the JWT form of a SPIFFE identity.

**Ticket 1: "We installed SPIRE Server and Agent yesterday. Which URL do we give Anthropic for `discovery` mode?"**
You may not have one yet. The SPIRE OIDC Discovery Provider is absent from a default SPIRE install. Deploy it as a separate service alongside SPIRE Server and make it publicly reachable, because `discovery`-mode federation relies on both conditions.

**Ticket 2: "Our job runs on bare metal. Is this for Kubernetes only?"**
No. The SPIRE approach applies on bare-metal hosts, virtual machines and Kubernetes pods, as long as SPIRE Agent runs there. A Kubernetes cluster that lacks SPIRE has another route, WIF with Kubernetes, which uses the cluster's native projected service-account tokens.

**Ticket 3: "Our division uses a commercial SPIFFE issuer. Which steps change?"**
Set up its OIDC discovery endpoint and JWT-SVID retrieval from the vendor's documentation, and make sure tokens include `iss` and `iat`. The `sub` and `aud` claims are already the same across implementations. From there, the steps for configuring Anthropic, acquiring and using the token, and scoping the rule carry over as they are.

**Ticket 4: "I administer SPIRE. Is that enough to finish the setup?"**
Only half of it. The SPIFFE deployment must issue workload identities and make JWT-SVIDs available to the workloads, which is your area. Someone also needs Claude Console permission in our Anthropic organization to create service accounts, federation issuers and federation rules.